**One epoch to confirm that scvi-tools can train**

A single epoch of training is how Anthropic's bio-research plugin (knowledge-work-plugins repository) confirms that an scvi-tools installation can train a model. Before `model.train(max_epochs=1)` runs, the sample dataset is registered with `layer="counts"` and `batch_key="cell_source"`, and a model is built with `n_latent=10`. The class used for both steps is `scvi.model.SCVI`. These lines make up the quick test in the plugin's `environment_setup.md` for scvi-tools:

```python
import scvi

adata = scvi.data.heart_cell_atlas_subsampled()
scvi.model.SCVI.setup_anndata(adata, layer="counts", batch_key="cell_source")
model = scvi.model.SCVI(adata, n_latent=10)
model.train(max_epochs=1)
```